**`user.define_outcome` event: `rubric` and `max_iterations` (Managed Agents, Amazon Bedrock, beta)**

`user.define_outcome` is one of the stored event types defined for the List Events response on Amazon Bedrock (`GET /anthropic/v1/sessions/{session_id}/events`). Its `rubric` field, a `BetaManagedAgentsFileRubric` or a `BetaManagedAgentsTextRubric`, says how to grade the outcome, which is what the agent should produce. Its `max_iterations` field is the number of evaluate-then-revise cycles before giving up, and it is null when the input event set none. Amazon Bedrock does not support outcomes, so any request that sends this event fails with a 400 error.